A backend engineer wants his API client to retry failed requests exactly as a library in another language does. Writing out every rule would take him a long time.

When something can't be described in detail, the author of "A field guide to Claude Fable 5" recommends giving Claude a reference. Diagrams, documentation or pictures can be included, but the author says "the absolute best reference is source code." The method is to point Claude Fable 5 at the folder of a library or design component and say what to look for, even if it is in a different language. According to the author, this gives Claude much richer detail on markup and structure than a screenshot does.

The example prompt: "This Rust crate in vendor/rate-limiter implements the exact backoff behavior I want. Read it and reimplement the same semantics in our TypeScript API client."